**Who gets the spend when a request has both a user and an API key?**

*I assumed that grouping Claude's cost report by actor would put all API traffic under the key that sent it. Instead I see people and service accounts. How does it choose?*

The API key is the last choice. In the Claude API's beta Get Cost By Dimension endpoint (`GET /v1/organizations/analytics/cost`), `group.actor` is the identity that usage is attributed to, picked in this order:

1. The user, if one is attributed.
2. Otherwise the service account.
3. Otherwise the federated (cloud-platform) identity.
4. Otherwise the API key.

A request sent with a key but attributed to a user therefore lands in that user's row. To see spend by the key that authenticated the requests, whoever the actor is, use `group_by[]=api_key_id` instead of `group_by[]=actor`.